A Claude user who no longer wants to log in with Google, and prefers only the emailed login link, can revoke the connection. The same fix is advised for trouble with Google login, after which the user attempts "Continue with Google" once more. In Google's list of connections, the user clicks the entry "Claude by Anthropic," clicks "See details," and finishes with the "Stop using Sign in with Google" button.